**Use account memory** controls memory sharing for a Cowork project when an organization deploys Claude Desktop with its own model provider. While it is on, Claude in the project can read what it remembers about the user, and Claude in chats and tasks outside projects can read the project's memory. That access is read-only: Claude can't change either memory from the other side. Sharing is on for every project, existing ones included, until it is turned off. The switch is under **Memory** on the project's page, or in the project's settings under **Memory** if the organization has turned on the project coordinator.